`Cookie`, `Forwarded`, `X-Forwarded-*`, `X-Real-IP`, and similar request headers are removed by the MCP tunnel proxy in Claude Enterprise, and the proxy adds no forwarding headers of its own. This affects any MCP server that builds its public URL from `Host` or from forwarding headers. For such a server, set the tunnel hostname directly in the server's configuration.